**Q: What is NexCode? I saw the name next to Claude and T-Mobile and couldn't tell whose product it is.**

A: NexCode belongs to T-Mobile: it is the company's in-house AI development platform. Engineers there use Claude within NexCode to move from product requirements and designs to working software more quickly. As described in Anthropic's December 17, 2026 article, Claude helps turn requirements into code that follows T-Mobile's standards and produces unit tests, which check that each piece works as intended. Claude also reviews new code as it is written, to catch problems before customers see them. The article said this lets teams spend less time on repetitive tasks.